**Review comments: an unconditional `setNextParams()` in a Java agent loop**

The pull request uses the Java SDK's beta tool runner, which runs Claude's tool calls and appends each turn automatically. The author wanted more output room and submitted this:

```java
BetaToolRunner runner = client.beta().messages()
    .toolRunner(ToolRunnerCreateParams.builder()
        .initialMessageParams(MessageCreateParams.builder()
            .model(Model.CLAUDE_OPUS_5_6)
            .maxTokens(1024)
            .addUserMessage("Compare today's weather across the West Coast.")
            .addTool(getWeather)
            .build())
        .maxIterations(10L)
        .build());

for (BetaMessage message : runner) {
    runner.setNextParams(runner.params().toBuilder().maxTokens(2048).build());
}
```

**Comment 1 (no change needed).** The setup is right: `addTool(getWeather)` belongs in `initialMessageParams`, and `maxIterations(10L)` bounds the loop.

**Comment 2 (blocking).** `setNextParams()` does more than change a number. Called in the loop, it tells the runner to skip its append, so the yielded message is lost and the new parameters are sent as they are. Since `runner.params()` only reads the current parameters, this body drops every response, including successful ones, and resends the same conversation.

**Comment 3 (suggested rewrite).** Mutate only when the reply was truncated, double the budget, and stop at a ceiling:

```java
long ceiling = 8192;

for (BetaMessage message : runner) {
    if (BetaStopReason.MAX_TOKENS.equals(message.stopReason().orElse(null))) {
        long current = runner.params().maxTokens();
        if (current >= ceiling) {
            break;
        }
        long doubled = Math.min(current * 2, ceiling);
        runner.setNextParams(runner.params().toBuilder()
            .maxTokens(doubled)
            .build());
    }
}
```

With this version the discard is intended: the truncated message disappears, and the same conversation prefix goes out again with a larger limit. Turns that finish normally never enter the branch, so the runner appends them itself and exits once Claude makes no further tool calls. At 8192 tokens the loop breaks and the truncated response is accepted.